**Q: We set a budget and approval rules on our agent. Do they cap what sandbox code does with a trusted organization's API key?**

They don't. On Claude Managed Agents (beta), a trusted organization is another organization whose API keys and access tokens you have allowed to work in your sandboxes. When sandbox code calls the Claude API with those credentials, the agent's budget, approvals and tool settings do not apply to the call.

The data settings change hands as well. Such calls follow the trusted organization's data retention, encryption and region settings. Before adding an organization, look at those three settings on its side, and keep in mind that malicious sandbox code can send your data to any organization you trust.